**Q: I'm not sure how to phrase requests to Claude for my 10x single cell runs. Are there example prompts somewhere?**

Yes, look in the 10x Genomics MCP Server Documentation. It contains sample prompts and prompting best practices for the 10x Genomics integration, the desktop extension in the Claude Desktop App that lets you run single cell analysis workflows such as Cell Ranger pipelines through conversation. The same documentation has more details on accessing the integration, which is open to any user with a 10x Cloud Analysis account. It's the place to go both for wording your requests and for access questions.